**We have a negotiated discount and some promotional credits. Do Claude Tag's spend limits use our discounted rate? The Usage page shows $0.00, which can't be right.**

Claude Tag spend limits, the monthly caps on what Claude in Slack can draw from your organization's usage balance, are enforced at list price. Your negotiated discount applies on the invoice, so it doesn't stretch a limit further. Limits reset each month.

The $0.00 is expected when the usage is covered by promotional credit, because promotional-credit usage shows as $0.00 on the Usage page. To see what that work amounts to, open the Analytics page and read the List price column instead.